**Q: We already pay for several market data vendors. Which ones does Claude for Financial Services plug into, and can it read our own data too?**

Claude for Financial Services connects to pre-built data sources that include LSEG, FactSet, S&P Global (Capital IQ), Morningstar, PitchBook, Moody's, Dun & Bradstreet, Daloopa, Box, Databricks, and Snowflake. Anthropic introduces that list with "including," so it is not presented as exhaustive. Firms can also connect their own internal data alongside these sources. On verification, Anthropic says Claude cites its sources so that teams can check the work.